**Estimating what Claude Code returns for its cost**

A Team or Enterprise organization weighing Claude Code's value can see what each commit, pull request and session costs, how much time is recovered annually, and the estimated productivity lift. If the inputs don't fit the organization's own assumptions, they can be changed, and each formula is displayed inline. Top spenders, spend concentration, automation leverage, observed metrics and calibrations are shown as well. All of this is on the Value tab under Analytics > Claude Code.